**`mcp-publisher init` for a remote-only server**

`mcp-publisher init` generates a `packages` entry in `server.json` even for a remote-only Model Context Protocol (MCP) server, meaning one available only at a public remote endpoint. Before publishing to the MCP Registry (in preview), replace the `packages` array with a `remotes` array:

```json
"remotes": [
  {
    "type": "streamable-http",
    "url": "https://weather.example.com/mcp"
  }
]
```

The remote URL must be publicly accessible.